`max_tokens` needs headroom when Claude API structured outputs are used with Claude Opus 5.6 or Claude Sonnet 5.6, because output that isn't returned can still count toward the limit. Allow about twice the expected output. Idle timeouts need room too: structured outputs stream in larger pieces, and during a long pause pings can be 30 seconds apart.